**Q: My manager says modernizing our legacy code basically means scrapping the old system and rewriting everything from zero. Is that what Anthropic's playbook recommends?**

No. Anthropic's guide "The Code Modernization Playbook" says that throwing away decades of refined business logic would be wasteful and risky. It defines code modernization as thoughtfully transforming how that logic lives in an organization's infrastructure, so the logic itself is kept.

The playbook is also critical of "lift-and-shift" migrations, which it says promise quick wins but "really just relocate problems to fancier real estate," at a not insubstantial cost. In its view, real modernization asks how the architecture can evolve, which tools would help the team work better, and which practices are holding it back.